**A breakpoint on the first `tool_result`**

The first `tool_result`, when it carries the cache breakpoint in a Claude tool-use loop with thinking, marks the end of what prompt caching stores for that request:

```text
User: ["What's the weather in Paris?"],
Assistant: [thinking_block_1] + [tool_use block 1],
User: [tool_result_1, cache=True]
Response: [thinking_block_2] + [text block 2]
```

Four items enter the cache: the original user message, `thinking_block_1` (Claude's first reasoning), `tool_use block 1`, and `tool_result_1`. The reply, `thinking_block_2` and `text block 2`, stays outside that entry, since a request caches its own content and not its response.